# Code review: parsing tool blocks from Claude Compliance API local session messages

This Python function handles one message returned by `GET /v1/compliance/apps/sessions/local/{local_session_id}/messages` in the Claude Compliance API. It was adapted from a parser for the claude.ai chat-messages endpoint.

```python
for block in message["content"]:
    if block["type"] == "tool_use":
        args = json.loads(block["input"])
        source = block["integration_name"]
    elif block["type"] == "tool_result":
        output = "".join(item["text"] for item in block["content"])
```

**The `type` switch is correct.** Both endpoints discriminate blocks as `text`, `tool_use` or `tool_result`. Here, `text` blocks also carry a `truncated` flag.

**Remove `integration_name`.** The tool variants in local session messages omit both `integration_name` and `mcp_server_url`. A `tool_use` block offers `id`, `name`, `input` and `truncated`.

**Guard `json.loads`.** `input` is a JSON-encoded string, but a truncated value is cut mid-document and is not valid JSON. Inputs are cut at `tool_use_input_max_bytes`, which defaults to 10000 bytes.

**Do not treat `output` as complete.** A `tool_result` holds only text. Non-text items are dropped and signalled through `truncated`, with an in-band item-count marker. Each text item is cut at `tool_result_max_bytes`, also 10000 by default. Keep `name`, `tool_use_id` and `is_error` too.

```python
for block in message["content"]:
    if block["type"] == "tool_use":
        args = None if block["truncated"] else json.loads(block["input"])
    elif block["type"] == "tool_result":
        output = "".join(item["text"] for item in block["content"])
        partial, failed = block["truncated"], block["is_error"]
```

**Raise the limits if fuller values are needed.** Passing `-1` for either parameter requests the server maximum of approximately 1 MiB. Larger values are clamped to that maximum, `0` is not valid, and cuts fall on a code-point boundary. The `truncated` checks stay necessary even then.